# Short glossary of terms in Enterprise Frontier Safeguards error handling

These entries are for a platform that offers Enterprise Frontier Safeguards (EFS) to its customers on Claude Platform.

**Approval error.** A 400 response with which Anthropic refuses a request in a workspace with EFS on. The field `error.details.error_code` holds `storage_not_approved`, `human_review_exemption_not_approved` or `access_transparency_not_approved`. The last of these can also come from the platform's workspace without EFS.

**Bucket registration.** The platform registers a customer's bucket with that customer's user profile. If the profile has been deleted and the bucket's activation is refused, the platform deletes the registration and makes a new one with the customer's current user profile and a new bucket name.

**External key.** A customer's key can fail to attach with `key_profile_mismatch`. The field to inspect on the external key is `user_profile_id`, spelled `userProfileId` in Java, `userProfileID` in PHP, and `UserProfileID` in C# and Go. If it is missing or wrong, the platform can delete the external key and add the customer's key again, provided that no workspace uses the key.

**Finish setup.** The place where the platform gets the file and commands that it gives the customer. After a bucket is registered again, the customer needs the new ones.

**Safety Case.** Responding to one can return a 403. Where the customer reviews that case from their own bucket, the platform leaves the response to them.

**Transcript.** What to look for after a 404 on reading a message. A platform that holds the bucket searches it for the message's Transcript, while a customer who holds the bucket does the review.